**What are the keyword arguments for Ruby's Claude Platform on AWS client? And how is the class spelled? My autocomplete isn't helping.**

The class is `Anthropic::AWSClient`, with `AWS` fully capitalized; writing `AwsClient` raises a `NameError`. Install two gems first:

```
gem install anthropic aws-sdk-core
```

The keywords are `aws_region:` for the AWS region and `workspace_id:` for your Claude workspace:

```ruby
client = Anthropic::AWSClient.new(aws_region: "...", workspace_id: "...")
```

When `AWS_REGION` and `ANTHROPIC_AWS_WORKSPACE_ID` are set in the environment, drop the arguments:

```ruby
client = Anthropic::AWSClient.new
```

Each value has to arrive by one route or the other, because Claude Platform on AWS provides no default region or workspace ID.